One teammate owns the login server for a fishing charter's trip-log agent, and another owns the tool server. The first has finished rerouting token calls around an IP allowlist, and the second asks whether anything is left on the tool server's side.

One change remains. When OAuth runs through an MCP tunnel, which is in research preview on Claude Platform, the MCP server has to be pointed at the tunnel issuer. It does so in its `/.well-known/oauth-protected-resource` response:

```json
{
  "resource": "https://mcp.<tunnel-domain>",
  "authorization_servers": ["https://auth.<tunnel-domain>"]
}
```

`resource` holds the MCP server's tunnel hostname, and `authorization_servers` is an array containing the authorization server's tunnel hostname. That second value is the same URL the authorization server publishes as its `issuer`. The existing allowlisted hostname does not appear in this response.